**`BetaWebhookEvent` (Claude API beta webhooks)**

`BetaWebhookEvent` is the object that every webhook payload in the Claude API beta takes the form of. It has four fields: `type`, which is always `"event"`; `id`; `created_at`; and `data`, a `BetaWebhookEventData` object. The top-level `type` only labels the object. The specific event name, such as `session.created` or `agent.updated`, sits one level down in `data.type`.

```json
{
  "type": "event",
  "id": "<event id>",
  "created_at": "<RFC 3339 timestamp>",
  "data": {
    "type": "session.created",
    "organization_id": "<organization id>",
    "session_id": "<session id>",
    "workspace_id": "<workspace id>",
    "id": "<deprecated resource id>"
  }
}
```